**Only the last spelling of a header is sent**

`X-Label` and `x-label` count as the same header in the `anthropic` Python SDK 1.x, so the later entry replaces the earlier one, even when the earlier one was set by the SDK itself. Claude API code that depended on both lines going out must join the values with a comma. A separate check applies to value types: `bytes` raises on 1.x, and the fix is `.decode()`.

```python
{"X-Label": "red", "x-label": "blue"}   # 1.x keeps "blue"
{"x-label": "red,blue"}                 # carries both
{"x-label": b"red".decode()}            # bytes decoded
```